**The browser can reach the host, but the app's download fails**

*We allowlisted downloads.claude.ai for browsers and it loads there, so the network side is done. Why does Claude Desktop on 3P still fail to download its workspace?*

Browser access isn't enough. Claude Desktop itself has to be allowed to reach `downloads.claude.ai`, which is one of the app's always required hosts. Claude Desktop on third-party (3P) fetches the VM workspace bundle and the Claude CLI binary from that host, and the download follows the app's proxy settings, so check the path those settings produce.

Inspection is the second thing to review. If a proxy or secure web gateway inspects this traffic, make sure that files from `downloads.claude.ai` reach the device complete and unchanged. Once the downloads can get through, have the user restart Claude Desktop and retry each download that failed.